**Q: What can Claude look up through the bolna connector?**

The bolna connector, which links Claude to the Bolna voice AI platform for phone-calling agents, has read tools that cover six lookups:

- list agents
- get agent details
- list call history
- get call details and transcript
- list call batches
- get account info and wallet balance

With these, Claude can show which agents you have and how one is configured, go through past calls and read a call's full transcript, and report on your batches and your wallet balance. Creating, updating and deleting agents belong to the connector's separate set of write tools.